srt-proxy, the standalone HTTP proxy of Anthropic's Sandbox Runtime, dials nothing before a verdict. It resolves an upstream's name and connects to it only after an allow from the decider, the separate process that rules on each request. A request that is denied, refused, timed out or malformed therefore leaves the host with no DNS query and no connection.